**Q: I made a signup form in Jotform a while back and need to change who gets notified, then put it on our website. My understanding is that the Form Creator plugin for Claude only makes brand-new forms. Right?**

That belief is mistaken. According to its Claude marketplace listing, Form Creator works with existing Jotform forms as well as new ones. It can find an existing form, preview it, edit its fields or notifications, and get a share link or embed code. For your case, the notification change falls under editing, and the embed code covers putting the form on a page. You need to connect your Jotform account first, since the plugin works with the forms you can access through it.